A widower's adult children have asked the family's wealth manager to start planning with their father. The will, a trust, recent tax returns and account statements are scattered across several systems, and the manager would normally spend time just assembling them before any planning could begin.

The Wealth.com connector in Claude for Financial Advisors, Anthropic's suite of connectors and skills for advisors, addresses this starting point. A connector gives Claude access to a wealth technology provider the advisor depends on. Through Wealth.com, Claude gets a structured view of each client's estate and tax picture, including trust and will summaries, tax return insights and the full balance sheet.

The manager can then begin planning from an organized summary of the available information instead of working through documents spread across multiple systems.